An engineer who cannot create federation issuers, federation rules, and service accounts in the Claude Console for their Anthropic organization lacks a permission needed to link AWS to the Claude API. Two more things must also be in place. The Lambda function, EC2 instance, ECS task, or EKS pod needs an attached IAM role, and the workload needs an AWS SDK or the `aws` CLI. These are the requirements for setting up Workload Identity Federation (WIF) from AWS.